Mira maintains a game-engine codebase and has a slow check that she wants Claude Code to run only during the week before a release. The rest of the time it should stay out of the way.

The hook-development skill of the plugin-dev toolkit, in Anthropic's claude-plugins-official GitHub repository, covers this as Pattern 9, "Temporarily Active Hooks." Hooks are Claude Code's event-driven automation, and this kind runs its work only when explicitly enabled by a flag file, a file whose presence acts as the switch. The script first tests for the file and leaves with `exit 0` if it is missing:

```bash
FLAG_FILE="$CLAUDE_PROJECT_DIR/.enable-security-scan"

if [ ! -f "$FLAG_FILE" ]; then
  # Quick exit when disabled
  exit 0
fi
```

Mira's check goes below that block. She must restart Claude Code after creating or removing the flag file for hooks to recognize the change.